**Where Claude's thinking feature is available**

*We deploy across several clouds. Is thinking production-stable beyond the first-party Claude API, and does it work with zero data retention?*

Thinking, the Claude Platform feature in which Claude reasons before it answers, has stable status on each of these platforms:

- Claude API
- Amazon Bedrock
- Amazon Bedrock (bedrock-runtime)
- Claude Platform on AWS
- Claude Models on Google Cloud (Anthropic managed)
- Claude Models on Google Cloud (Google managed)
- Microsoft Foundry

The feature is also eligible for zero data retention, abbreviated ZDR. That eligibility has a condition: restrictions apply to Covered Models, so check whether the model you intend to use falls into that group.